Rust, Go, and Java programs that move from Claude Models on Google Cloud (Google managed) to Claude Models on Google Cloud (Anthropic managed) must change how they import and create the SDK client. A Rust program built on `vertex::ClientBuilder` switches to `google_cloud::Client`. Go code that used `vertex.WithGoogleAuth()` calls `googlecloud.NewClient()` instead. In Java, the old `VertexBackend` makes way for `GoogleCloudBackend`.